Sofia's GitHub connection in Claude shows as connected, and her personal repositories are listed. The private repositories of her employer's GitHub organization are missing, although the colleague at the next desk sees them.

That organization may require single sign-on (SSO). With Claude's GitHub integration, when an organization requires SSO, each user must separately authorize the Claude app for it, so her colleague's authorization doesn't cover Sofia. Until she authorizes the app, GitHub filters that organization's private repositories from her view, even though her connection is otherwise working. When Claude detects this state, the repository picker shows a banner prompting her to authorize SSO. She completes the step at github.com/settings/applications by opening the Claude entry and clicking "Grant" next to the organization under Organization access. A button that reads "Request" means a GitHub organization admin must approve.